Mei is comparing three proxy products for her university's research computing group, which wants Claude Code requests to pass through one central service. Her first question for each vendor is what kind of request the product understands.

The service will act as an LLM gateway, a product that accepts Claude Code's requests and forwards them to a model provider. Whichever product she picks must accept one of the API formats that Claude Code supports for gateways. Most gateways serve the Anthropic Messages API at this endpoint:

```
POST /v1/messages
```

The rollout steps for a Claude Code gateway assume that format, and the first checkpoint sends its test request to this path. Mei therefore asks each vendor whether the product serves `POST /v1/messages`, and if it does not, which other supported format it accepts.